**Could someone outline the full job of sending OAuth through an MCP tunnel on Claude Platform? I'm estimating the work and need to know which systems change.**

Three systems change, one per step. MCP tunnels are in research preview.

1. The tunnel proxy gets a route for the authorization server, followed by a restart (`docker compose restart mcp-proxy`, or `helm upgrade`):

```yaml
routes:
  mcp: http://your-mcp-server:8080
  auth: http://your-auth-server:8080
```

2. The authorization server serves split-endpoint discovery metadata at `/.well-known/oauth-authorization-server`, meaning `authorization_endpoint` points at your existing allowlisted hostname and everything else points at the tunnel.
3. The MCP server's `/.well-known/oauth-protected-resource` response names the tunnel issuer, `https://auth.<tunnel-domain>`, as its authorization server.